**`logging.INFO` and the "Selecting query engine N" line**

`logging.INFO` on the root Python logger, with a `StreamHandler` writing to `sys.stdout`, makes the LlamaIndex router's decision visible in the Claude Cookbook RouterQueryEngine notebook (March 1, 2024). Each test query logs a "Selecting query engine N" line that includes the reason for the choice. One POST to `https://api.anthropic.com/v1/messages` appears before that line and another follows it.

```python
import logging
import sys

logger = logging.getLogger()
logger.setLevel(logging.INFO)
logger.handlers = []
handler = logging.StreamHandler(sys.stdout)
handler.setLevel(logging.INFO)
logger.addHandler(handler)
```